**Q: Our MCP client has tried the well-known URL for resource metadata since we first wrote it. Does SEP-985 do anything for us?**

Yes. SEP-985, a Model Context Protocol (MCP) proposal created on 2025-07-16, states that clients already supporting metadata probing gain improved interoperability. Probing means requesting `/.well-known/oauth-protected-resource` to find the protected resource metadata, which names the authorization server.

The proposal made probing the defined fallback when a 401 response arrives without a WWW-Authenticate header, or with one that has no `resource_metadata` parameter. Servers that cannot feasibly send the header are allowed to omit it, and your client can still locate their metadata. Check your ordering, though: in the accepted flow, the client reads the header first and probes second. The SEP is Final and preserved as history, so verify details against the current MCP specification.